`thinking` and `redacted_thinking` blocks are content blocks in Claude's assistant turns, and the Claude API expects them back untouched. Three changes break that rule: editing a block, reordering it, and dropping it from a run of blocks. Each produces this 400 `invalid_request_error`:

```text
messages.{i}.content.{j}: `thinking` or `redacted_thinking` blocks in the latest assistant message cannot be modified. These blocks must remain as they were in the original response.
```

Resend every assistant turn exactly as you received it.